Getting a time on the calendar is the job of an interview invitation, and selling the role comes later. An invite written to that purpose stays brief. The candidate learns that they are advancing, who they will meet, how long it will take and whether it is in person or by call. They get two or three specific times to choose from and are told what to bring, for instance tools, references or a license. Anthropic's Small Business plugin sets out this format in its hiring-screener skill.